**Decision guide: how much should Claude Tag take on in a channel?**

With Claude Tag, the team chooses how proactive Claude is in each channel it has been added to. The first question is whether the need is for replies or for ongoing work.

**If the need is replies to individual messages**, either give Claude a job that lists which messages to pick up, or tell it to chime in whenever it has something useful to add.

**If the need is progress on a larger goal**, hand Claude a standing responsibility. This is a job that Claude pursues on its own over days or weeks, deciding what needs doing and acting on it rather than waiting for a request. Three shapes are common:

| Situation | Shape | What Claude does |
|---|---|---|
| A launch or event spread over many threads | Coordination work | Reads where decisions land, updates trackers, reminds owners as dates approach, and flags what has slipped |
| A specific result to reach or maintain, such as a queue under a day old or a migration finished by quarter end | Owning an outcome | Watches what affects the result, acts on what it can move, and brings the parts needing a decision to you with a recommendation |
| Work lasting months while people rotate | Continuity through change | Remembers what was decided and why, answers "where did we land on this," and points out when a new proposal contradicts an earlier call |

A team worried about a missed reminder before launch day is describing coordination work. One worried that a newcomer will reopen a settled question is describing continuity through change.